Two steps in a film post-production house's nightly job timed out with no reply: publishing a new version of its shot-naming plugin, and deleting an obsolete one. The developer wants to rerun the whole job and be done.

The Plugins API for Claude Enterprise organizations calls for different handling of each step after a `500`, a `503`, or a lost response.

The upload, whether it creates a plugin or a version, might have been stored despite the failure, so it should not simply be sent again. He first needs to learn whether it landed. This call lists the plugin's version history, newest first:

```http
GET /v1/organizations/plugins/{plugin_id}/versions
```

Repeating the deletion returns `404` if the first attempt succeeded. The job should record that as success, provided that the IDs in the request are right. Removing an installation setting (the rule for who can use a plugin) behaves the same way.